Running out of context with significant uncommitted work is the one outcome to warn Claude about when inviting it to spend its entire output context on a very long task. The same prompt should tell Claude to plan its work clearly and to continue systematically until the task is complete, so that components are finished efficiently before it moves on. In Anthropic's guidance for current models, including Claude 4.6 and later models and Claude Haiku 4.5, this technique is called encouraging complete usage of context.